**How does my Claude Code mod actually make a pane show up, and how do I get rid of it?**

*I wrote a `ui.render` hook for `{ component: 'Pane' }`, but nothing appears. Do I have to create the pane somewhere?*

Yes. A pane, the sidebar or framed region a mod draws in, exists only after the mod calls `$.ui.open` with an `id` of your choosing. In JavaScript:

```javascript
await $.ui.open({ id: 'hello-tabs', title: 'Hello tabs', focus: true })
```

That `id` acts as the pane's name. Your `ui.render` hook compares `e.requestId` against it to know the pane is yours, and you hand the same value back to close it:

```javascript
await $.ui.close({ id: 'hello-tabs' })
```

Pick a distinctive `id`, because `$.ui.open` rejects when another mod already has a pane open under that name.